**Trimmed the noise, but Claude still reads too much**

Jonas works on a Python backend in a monorepo. He already stopped another team's instruction files from loading and blocked reads of vendored code:

```json .claude/settings.local.json
{
  "claudeMdExcludes": ["**/packages/web/**"]
}
```

```json .claude/settings.json
{
  "permissions": {
    "deny": ["Read(./**/vendor/**/*)"]
  }
}
```

Even so, Claude Code reads file after file of his own code to find where a class is defined.

A code intelligence plugin is the missing piece, and it pairs well with what he has. `claudeMdExcludes` and `Read` deny rules keep irrelevant content out of Claude's context. Code intelligence deals with the code that remains: it connects Claude to a language server, so Claude locates a definition without reading through those files. Jonas installs the Python plugin from the official marketplace and makes sure the Python language server binary is on his machine.